Lena runs a tutoring platform that charges each school's Claude usage to the school. Two schools fail with HTTP 403 on the same afternoon, and her dashboard lumps both under "forbidden".

The Claude Messages API (`POST /v1/messages`) separates them in `error.details.error_code`. Both codes concern the user profile that the request names, the profile given in the `anthropic-user-profile-id` header.

The first school returns `user_profile_billing_not_authorized`. Either the customer that the profile represents has not authorized the caller to bill them, or the authorization that the request's credential uses has ended. The response does not say which of the two applies.

The second school returns `user_profile_not_billable`, which says only that the request's user profile cannot be billed. There is no more specific error code, and no reason is given.